`/corporate-legal:cold-start-interview` is the command that runs the setup interview for the corporate-legal plugin in Anthropic's claude-for-legal GitHub repository. The underlying skill, cold-start-interview, is modular. It first identifies which of four practice areas apply to the user: M&A, Board & Secretary, Public Company and Entity Management. It then asks targeted questions for each active module and writes only the relevant sections to the plugin's config.

```
/corporate-legal:cold-start-interview
```